**Why `cache_control` is ignored by the prefix check**

`cache_control` markers tell the Claude API where to cache, and Claude never reads them as content. For that reason they play no part in the prefix check, which models with preserved thinking (Claude Mythos 5.2 and Claude Sonnet 5.5, for example) run on thinking blocks that you send back. The check asks whether `system`, `tools`, or an earlier message changed after a block was produced. A difference in these markers alone isn't such a change, while a difference in the text that they're attached to is.